**"Managed settings on <host> block desktop skills and plugins."**

*Q: New here. My SSH session in Claude Desktop says `Managed settings on <host> block desktop skills and plugins.` and none of my plugins are there. What happened?*

A: The host's administrator set `disableSideloadFlags` to `true` in that host's Claude Code managed settings. With that key, a remote session loads no plugin from your device at all, so you lose the whole plugin and not just its hooks. Hooks that are set up on the host itself are unaffected and keep running.

The wording depends on your app version. On versions before Claude Desktop 19.9903.0, the message for the same situation begins with `Desktop skills and plugins are off in this session.`